**Q: I only want to try the Sentry triage Managed Agents quickstart once. I gather a single script cleans it all up afterward?**

That's correct. For a disposable evaluation of the Sentry triage quickstart in anthropics/claude-quickstarts, one command removes everything:

```
uv run python teardown.py
```

The cleanup matters because the quickstart is a scheduled deployment. Its cron schedule lives on Anthropic's platform, with no host process running on your machine. The quickstart's `CLAUDE.md` tells Claude not to leave the schedule active without asking the user, so the decision to keep the schedule or tear it down is yours.